When a model cannot complete a request, such as a review that it is unable to perform, a written explanation of the problem uses billable output tokens. On the Claude API that spend can be avoided by having the model emit a marker like `<CANNOT_REVIEW>` in that situation and halting generation there. The mechanism is a stop sequence, with the marker registered as the sentinel that triggers the early exit.